**A home-directory exception that has no effect in Claude Code**

Someone who denies `Read(~/notes/**)` and then lists `Read(!~/notes/public/**)` might expect the `public` folder to be exempted, but Claude Code carves nothing out. Rules anchored with `~/`, `//`, or `/` are out of reach for this kind of exception, even when the exception repeats the identical prefix. The cause is how Claude Code interprets a `!` negation pattern in deny and ask rules: it treats the pattern as relative to the current directory, whichever of those prefixes follows the `!`.